By the time you rotate a tunnel token, the OIDC JWT minted for the install will have expired. For MCP tunnels on Claude Platform (research preview) using Docker Compose with programmatic access, mint a new one and export it as `ANTHROPIC_IDENTITY_TOKEN` before re-running the setup component. The federation rule ID (`fdrl_...`) goes in `ANTHROPIC_FEDERATION_RULE_ID` and the organization ID in `ANTHROPIC_ORGANIZATION_ID`. A workspace-scoped rule also calls for the workspace ID (`wrkspc_...`) in `ANTHROPIC_WORKSPACE_ID`. The tunnel ID (`tnl_...`) is exported as `TUNNEL_ID` only when the install had it set.